**Q: We're building a desktop automation agent on Claude's computer use toolset, plus a few tools we wrote ourselves. Will `input_examples` work across all of them?**

A: It will work on only some of them. In the Claude API, `input_examples` is a tool definition field containing example inputs that show Claude how to call a tool. Support breaks down like this:

- User-defined tools support it, which covers the ones your team wrote.
- Anthropic-defined client tools support it.
- Server tools don't support it.
- The computer use and browser use toolsets don't support it.

Computer use runs client-side, yet its toolset is explicitly excluded, so add examples to your own tools and leave them off the computer use entry. Where the field is supported, it needs no beta header.